One values file is done and one remains for a vineyard inventory app. The agent server has been upgraded for the outbound proxy, and the developer now has to switch the sandboxes over.

This is the sandboxes' side of the egress gateway in self-hosted Claude Managed Agents on Kubernetes. Running `kubectl -n cma-server get svc` lists the server's two Services, named `cma-server` and `cma-server-egress` in a new install. In `cma-values.yaml`, change `egress.mode` to `gateway` and add a `gateway` block under `egress` with the names that the command listed:

```yaml
egress:
  mode: gateway
  gateway:
    serviceIP: 34.118.224.53   # the address chosen for the gateway
    serverService: cma-server
    serverEgressService: cma-server-egress
    apiServerCIDRs:
      - 203.0.113.10/32        # the cluster's API endpoint
```

Keep the other `egress` values. If the API endpoint's port isn't 443, also set `egress.gateway.apiServerPort`, unless Amazon VPC CNI enforces network policy. Then run `helm upgrade cma kubernetes/chart --namespace cma -f cma-values.yaml --wait`.